**We barely call our backup model directly. Do its limits matter?**

*Nearly all our traffic targets Claude Opus 5.5. The model we named in `fallbacks` is one we hardly use, so I never looked at its rate limits.*

Look at them now. In server-side fallback, a beta of the Claude Messages API, every attempt counts against the rate limits of the model that runs it. The declined attempt uses Claude Opus 5.5's limits, and the retry uses the fallback model's. When the fallback model has no room, the retry can't produce an answer and your app receives the refusal. Estimate how many refusals your workload produces and size the fallback model's limits to absorb that volume. Note also that a rate limit hit on the first model comes back as usual, without triggering any fallback.